**Azure-hosted Foundry, Messages API: which Claude models have non-beta interleaved thinking?**

Seven models. Interleaved thinking lets Claude think after a tool returns and before it makes another call or replies. On Microsoft Foundry (hosted on Azure), its Messages API status is available for three Opus models (Claude Opus 5.5, Claude Opus 5 and Claude Opus 4.8), three Sonnet models (Claude Sonnet 5.6, Claude Sonnet 5.5 and Claude Sonnet 5) and one Haiku model (Claude Haiku 5.5). Claude Haiku 4.5 is also listed there, but with beta status: it interleaves only with the deprecated extended thinking and the beta.